**Can I declare an MCP server now and wire up its tools later?**
*I'd like to list a second server in the agent as a placeholder.*

The API won't accept that. A Claude Managed Agents (beta) agent definition must pair servers and toolsets in both directions. Every entry in `mcp_servers`, the array of declared Model Context Protocol servers, has to be referenced by an `mcp_toolset` in the `tools` array. Every `mcp_toolset` has to reference a declared server. An unreferenced server or a dangling toolset gets the definition rejected. For a server named `github`, the matching entry is:

```json
{ "type": "mcp_toolset", "mcp_server_name": "github" }
```

Add the second server and its toolset together, or leave both out for now.